**Tunnel object in a List Tunnels response**

Each tunnel object in the `data` array of the example 200 response from List Tunnels (`GET /v1/tunnels`, Claude API) has six fields: `id`, `archived_at`, `created_at`, `display_name`, `domain` and `type`. The value of `type` is `"tunnel"`. The Tunnels API is in research preview, requires `anthropic-beta: mcp-tunnels-2026-06-22`, and may change without a deprecation period.

```json
{
  "id": "id",
  "archived_at": "2019-12-27T18:11:19.117Z",
  "created_at": "2019-12-27T18:11:19.117Z",
  "display_name": "display_name",
  "domain": "domain",
  "type": "tunnel"
}
```